**Q: We gave one of our Claude API External Storage entries a confusing name, and it's already `draining`. My understanding is that I can still rename it at this stage. Is that correct?**

Yes. Update External Storage, part of the Claude API's beta organization endpoints, works in any status, so storage that is `draining` can be renamed just like storage that is `pending_configuration`, available or `active`. The endpoint is a POST to the storage's own path:

```
POST /v1/organizations/external_storage/{external_storage_id}
```

It does two things: it renames the External Storage, or it clears the name. If the confusing label is worse than none, you can remove it instead of picking a new one.